Which email attribute should Microsoft Entra ID send when someone signs in to Claude through SAML single sign-on (SSO)? The answer is `user.mail`, or else whichever attribute the organization will use for SCIM provisioning, because a mismatch between the two is the most common cause of login failures. SCIM exists only on Enterprise plans and eligible Console organizations. The setting to check is the email claim under **Attributes & Claims** in the Claude application's SAML configuration.